A knowledge-base sync for a product design team caches file identifiers on Monday. By Wednesday, several fetches fail with a 404, yet the designers insist the files are still there and that they edited them yesterday.

```text
No file is found with the provided id.
```

The editing is the cause. In Anthropic's Compliance API, a file with a `claude_proj_file_...` ID, a file in the new projects experience, gets a new ID on each save. An ID from before the last save usually returns this `not_found_error` even though the file remains, so the sync should not mark it as deleted on that evidence.

The current ID comes from listing the project's attachments:

```text
GET /v1/compliance/apps/projects/{project_id}/attachments
```

The sync then replaces the cached ID with the current one and fetches again.